An upload target, the URL where a Claude connector's storage receives a file under the experimental `io.modelcontextprotocol/files` MCP extension, is tested by sending it a file from a machine outside the developer's network. Replace `FILE` and `URL`, and use the target's own method and headers:

```bash
curl --http1.1 --ipv4 --request PUT --data-binary @FILE \
  --header 'Content-Type: application/pdf' --header 'Expect:' --max-time 80 \
  --output /dev/null --write-out '%{http_code}\n' 'URL'
```

The output is the storage's status, such as `200`. A target with no `Content-Type` needs `--header 'Content-Type:'`, which stops curl from adding one. Files over 200 MiB need `--max-time` raised to 30 plus one second per 4 MiB.